**Q: I've been told the BoldTrail BackOffice plugin for Claude has a tool that turns a document into a signature package, separate from the one that creates a package. Is that correct?**

Yes. The BoldTrail BackOffice plugin in the Claude marketplace lists both `convert_document_to_signature_package` and `create_signature_package` as distinct tools. They match one of the uses that the listing states for this real estate plugin, which is sending documents for e-signature through the connected BoldTrail BackOffice integration. Two more document tools appear alongside them: `approve_review_document` and `assign_document_to_transaction_task`. The name of that last tool links a document to a task on a real estate transaction.